A mobile developer's teammate shared a Claude Code mod that rewrites the arguments of tool calls. Since she installed it, a call in auto mode gets refused, Claude tries again, and the second attempt is refused as well. Both times the reason is `a hook changed this call's input after the model wrote it`.

The retry is expected: that denial message tells Claude to issue the call one more time, as recorded. A second denial tells her that the hook alters the input on every attempt, always after auto mode's server-side classifier has reviewed it.

She has two ways forward in Claude Code. She can turn off the mod or hook that makes the change, bearing in mind that the message doesn't name it and a `PreToolUse` settings hook can also be responsible. Or she can leave auto mode and approve the call herself.